**Are twenty recorded chats enough?**

Yes. Twenty falls inside the range of 10 to 30 ordinary conversations that is sufficient when investigating lost reasoning on a Claude model with preserved thinking, such as Claude Mythos 5.2, where changing history invalidates later `thinking` blocks. Hold on to those request recordings until the work is finished, since they get used again: replaying them is how you obtain the Claude API's own account of what broke. In that replay role the set is called the test slice.